Custom Data Retention and Org Data Export do not reach the local folders of the now-closed Claude Science desktop app, because Anthropic doesn't host a copy of those folders. An organization's endpoint tooling governs them the same way it governs any other local application data. Anthropic does receive some data from the app, including the session transcripts available to Enterprise organizations that have the Compliance API enabled.